**Q: Any trick to stop Claude's prompt cache from expiring while an async data import grinds away?**

Yes. With async tools on the Claude Messages API, a wait that outlasts the cache's lifetime loses the cache, but you can keep it by resending a request before it expires.

Resend the previous request, meaning the one that Claude answered with the wait call (its call to the wait tool), and set:

```
max_tokens: 0
```

Timing matters: the resend has to go out before the cache expires. Also, not every request can use `max_tokens: 0`. The requests that can't are listed under pre-warming the cache, so confirm yours isn't among them before depending on this for the import.